Having found a passing setup for a legacy-code porting tool (an upper Claude tier at medium effort), an engineer wonders which cheaper Claude API configuration to try next and when to quit. In an eval-driven cost search, that setup is the incumbent, and the walk over model tiers and effort levels steps down a tier, entering only cells projected to cost less than the incumbent.

A replay of one measured frontier-hard migration shows the path. From the incumbent, the walk goes to the mid tier's low-effort cell, a probe the actual program never ran. On a fail there, it steps right to the mid tier's medium-effort cell. The program did run that one: it cost less than the incumbent and failed badly. The walk stops at that point, because the mid tier's high-effort cell is priced above the incumbent and gets pruned. The engineer's own eval may branch differently.